**Seems wasteful to drop partial output. If the Claude API refuses midway, can I keep the earlier text and run the tool call that finished?**

No on both counts. A refusal that lands partway through leaves the blocks generated so far in `content`, but they are incomplete and belong in the bin.

The finished-looking tool call is the trap. A refusal can arrive after a whole `tool_use` block has been produced. In that case `stop_reason` reads `"refusal"` where you'd otherwise have seen `"tool_use"`, and the call must not be executed. An agent loop that scans `content` for tool calls will get this wrong, so gate execution on the stop reason: when it's `"refusal"`, discard every block and run nothing.